**Q: If a pattern check turns up nothing, why bother reporting it? I'm trying to understand how Claude for Manufacturing's root-cause-capa skill handles the empty results.**

The skill counts a check that ran and found nothing as evidence, and places it in the appendix. Its example is the statement "Failures did not cluster by shift or by operator", which is what makes clustering by material lot meaningful. The skill separates three states: a check came back clean, a check found something, or a check could not run. Clean checks are reported alongside those that found something, and any check that could not run is reported separately. Collapsing the three states, the skill says, misleads.